**Q: I was testing the sign-out endpoint on the Claude platform and figured my own account was the safest target, but I got a 400 back with `cannot_sign_out_self`. What happened?**

The request pointed at the user that your API key or token belongs to. In the beta organization Users API, `cannot_sign_out_self` is returned with HTTP status 400 when the member named in the Sign Out User request is the same user who owns the credential making the call:

```
POST /v1/organizations/users/{user_id}/sign_out
```

Because your own user ID was in `{user_id}` and your own key or token made the request, it was refused. The error's `details` object has the type `BetaCannotSignOutSelfErrorDetails` and carries `error_code: "cannot_sign_out_self"`.